500 and 529 are distinct status codes on the Claude API, even though both describe trouble on the service side. A 500 has the error type `api_error` and commonly signals an issue in Anthropic's service. A 529 has the error type `overloaded_error` and says that the API is temporarily overloaded. Both are retryable, so a client may send the same request again after either response.